Helen, a finance director, clicked the button that lets Claude use a connected service without asking, and now regrets it. She has gone through every page of the Outlook add-in's settings looking for an undo.

There isn't one. No setting in the Claude for Outlook add-in clears a connector's "Always allow" choice. What removes it is deleting the add-in's data on the device, for example when Helen or an administrator clears the Office add-in cache on Windows. A saved permission mode is removed with it.

The cost is wide. The same deletion takes chat history, memory notes, uploaded skills, connector registrations, and settings, for every Claude for M365 add-in that uses the same storage. If Helen only needs the connector inactive, she can switch it off through the + button and "Connectors", though the choice returns when it is switched back on.